Olga runs operations at a 60-person furniture maker and has inherited the annual review cycle. Employees need something to fill in about their own year, supervisors need a format for writing up their people, and the leadership meeting needs ratings laid out side by side.

The `performance-review` skill covers all three needs. It belongs to the human-resources plugin in Anthropic's GitHub repository anthropics/knowledge-work-plugins, in the file human-resources/skills/performance-review/SKILL.md. The skill generates performance review templates and helps structure feedback for self-assessments, manager reviews and calibration prep. The plugin is primarily designed for Cowork, Anthropic's agentic desktop application, and also works in Claude Code.

Olga installs it with:

```bash
claude plugin marketplace add anthropics/knowledge-work-plugins
claude plugin install human-resources@knowledge-work-plugins
```

She then invokes the skill with the slash command `/performance-review`, whose argument is an employee name or a review cycle.